`ticket_contents` is the parameter that brings a customer's message into Anthropic's example ticket routing prompt for Claude. In Python, the function `classify_support_request` receives it, and an f-string places it between `<request>` tags. This shortened version shows the insertion:

```python
def classify_support_request(ticket_contents):
    classification_prompt = f"""You will be acting as a customer support ticket classification system.

        Here is the customer support request you need to classify:

        <request>{ticket_contents}</request>
        """
```

The variable is spelled `ticketContents` in TypeScript, C#, Go and Java, and `$ticketContents` in PHP.